The Rivet ISV (independent software vendor) admin automation scenario in the Zoom plugin's rivet-sdk skill, from anthropics/knowledge-work-plugins, has a three-step flow. The backend receives an internal request to create or update Zoom resources, Rivet endpoints wrap the REST calls, and webhooks confirm the completion state. Two risks are listed for it. One is a missing `accountId` or stale S2S (server-to-server) credentials. The other is a mismatch between event and API schemas across versions.